**Q: Halfway through a tool runner loop I sometimes have what I need from Claude already. Must it run to the end?**

It doesn't have to. A `break` statement ends the loop at any iteration, so you can inspect a message and leave as soon as you're satisfied.

Without a `break`, the tool runner, the beta Claude SDK helper that runs tools and returns their results to Claude, finishes in one of two ways:

- Claude returns a message that has no tool use in it.
- The runner reaches `max_iterations`, an optional cap that applies only if you set it.

Use `break` when the decision depends on a message's content, and `max_iterations` when you want a fixed ceiling. Some SDKs spell the cap differently, such as `MaxIterations` in Go.